**My approval handler only fires on `session.status_idle`, and some tool calls sit unanswered while the session still says `running`. Doesn't a pending confirmation always idle the session?**

Not always. In Claude Managed Agents (beta), a call can wait for your confirmation while the session remains `running` in two situations: when the agent has workflow runs open, and when the session has async tools, which let the agent continue while a call waits for your answer.

Trigger your handler on the tool call events themselves. When an `agent.tool_use`, `agent.mcp_tool_use`, or `agent.custom_tool_use` event arrives, read its `evaluated_permission`. If the value is `ask`, answer the call then with a `user.tool_confirmation` event, without holding out for an idle event.